Encoding every camera picture as PNG and loading it back seems wasteful to Henrik, who develops a WPF inspection tool for a shipyard. He wants a faster way to produce images.

The Zoom plugin's UI Integration Guide for Zoom Video SDK Windows offers writing directly to a WPF `WriteableBitmap` as a higher-performance alternative to the PNG-stream conversion. Its example first creates and locks the bitmap:

```csharp
var writeableBitmap = new WriteableBitmap(width, height, 96, 96, PixelFormats.Bgr24, null);
writeableBitmap.Lock();
```

Inside an `unsafe` block, it gets a pointer and row stride, then writes the pixels:

```csharp
byte* backBuffer = (byte*)writeableBitmap.BackBuffer;
int stride = writeableBitmap.BackBufferStride;
```

After the block, it finishes in this order:

```csharp
writeableBitmap.AddDirtyRect(new Int32Rect(0, 0, width, height));
writeableBitmap.Unlock();
writeableBitmap.Freeze();  // Thread-safe
```

The rectangle passed to `AddDirtyRect` covers the whole image, and `Freeze()` makes the result thread-safe.